**`ask` as a value of `evaluated_permission` (Claude Managed Agents)**

`ask` is the `evaluated_permission` value that marks a tool-use event in Claude Managed Agents as needing an answer from the client. The answer is a `user.tool_confirmation` event, and the time to send it is when the tool-use event arrives on the session's event stream. The call is paused until then and waits indefinitely. Without async tools, the pause also blocks new messages to the session.